**Fast Decision Tree: events missing**

The Fast Decision Tree, step 7 of the Contact Center Web 5-Minute Preflight Runbook in the partner-built Zoom plugin (Anthropic's knowledge-work-plugins repository), has a branch for absent events in a Zoom Contact Center integration. It reads: "Events missing -> listener registered too late or detached unexpectedly." The runbook's lifecycle order places listener and delegate registration right after getting the channel service and before any actions.